**Dynamic workflows in Claude Code 2.1.271**

Dynamic workflows received two sets of changes in Claude Code 2.1.271. First, they pause when the user hits a usage limit and continue automatically when the limit resets, where previously the affected agents were dropped. Second, sizing changed: the default dynamic workflow size became small on Pro plans, and the guideline for the medium size was lowered from 15 agents to 10.